**How can I tell whether a given Claude model takes the effort parameter at all? I'm routing between a few of them.**

Check whether the model has a default effort value. A Claude model with no default effort doesn't support the parameter, which is the control for thinking depth, latency, and cost.

These five models each have a default on the Claude API:

| Model | Default effort |
| :--- | :--- |
| Claude Fable 5.2 | `high` |
| Claude Sonnet 5.5 | `high` |
| Claude Opus 5.6 | `medium` |
| Claude Sonnet 5.6 | `medium` |
| Claude Haiku 5.5 | `medium` |

If your router also targets a model outside this group, confirm that it has a default value before adding effort to its requests.